An aquarium's feeding-schedule agent has controlled a desktop program for months, and its developer now wants the current way of giving Claude a screen, mouse and keyboard. The computer use tool's current form is the `computer_toolset_20260801` client toolset, a single `tools` entry whose actions her application runs. Moving to it from `computer_20251124` or `computer_20250124` touches two places in the request.

The beta header goes first: she stops sending `anthropic-beta: computer-use-2025-11-24` (or `computer-use-2025-01-24` for the older version). Then the entry changes. This was her old one:

```json
{
  "type": "computer_20251124",
  "name": "computer",
  "display_width_px": 1024,
  "display_height_px": 768,
  "display_number": 1
}
```

The replacement is `{"type": "computer_toolset_20260801"}`. She deletes `name`, `display_width_px`, `display_height_px`, `display_number` and, if present, `enable_zoom`, because the toolset rejects every one of those fields. These edits ship together with the other migration changes, such as the agent loop update.